A travel-booking assistant written in Java begins with search tools and needs different tools once the customer picks a trip. Its developer wants to add and remove tools partway through a conversation and is checking which SDK version has the types.

The Anthropic Java SDK added tool addition/removal blocks and `tool_change` events in version 2.52.0 (2026-07-24). Version 2.53.0 (2026-08-07) then added the `mid-conversation-tool-changes-2026-07-01` beta, so 2.53.0 is the first version with the blocks, the events and that beta together.

Nearby releases matter for other parts of his assistant. Version 2.52.0 also expanded the client-side fallback credit token types and added a server-side fallbacks default option. Version 2.58.0 (2026-08-26) added the `updates` thinking display mode, which was in beta. Moving to 2.58.0 or later includes everything listed here.